**Letting Claude know the branch for pull request prompts**

A prompt such as `open a PR for this change` can reach Claude with an added line like `Current branch: feature/auth`, while the transcript shows the message as typed. Prompts with no mention of a pull request pass untouched, and so do prompts sent outside a git repository, where the git command returns a nonzero `exitCode`. A Claude Code mod does this in JavaScript with `prompt.submit`:

```javascript
on('prompt.submit', async ($, e, next) => {
  if (!/\bPR\b|pull request/i.test(e.text)) return next(e)
  const git = await $.process.run(['git', 'branch', '--show-current'])
  if (git.exitCode !== 0) return next(e)
  return next({ ...e, context: [...(e.context ?? []), 'Current branch: ' + git.stdout.trim()] })
})
```